The developer of a wine-pairing assistant has three wishes: throw away a reply and ask again, add a line such as "stick to bottles we stock" after a lookup, and sometimes write a lookup's answer by hand. He's about to rip out the SDK helper and rebuild everything.

All three fit inside the Claude SDK tool runner (beta). By default it appends the assistant message and any tool results to its own history after each tool-call turn. Taking over message history replaces that default for an iteration, and it exists for exactly these cases: retrying a turn, injecting a follow-up message, and building the tool result yourself.

You take over by modifying the runner's messages in the loop body. The method varies by SDK: `append_messages()` in Python, `pushMessages()` or `setMessagesParams()` in TypeScript, `PushMessages()` or `SetParams()` in C#. For that iteration, keeping the conversation valid becomes your job.